The Claude Code JetBrains plugin runs Claude Code in the IDE terminal. For that reason, permission modes, which set the actions Claude can take without asking, are switched exactly as in the CLI. Press `Shift+Tab` during a session to cycle through the modes, or pass `--permission-mode` when launching to choose the mode the session starts in:

```bash
claude --permission-mode plan
```